**My users speak a language that isn't in Anthropic's benchmark results for Claude. I assume that means it's unsupported?**

That assumption is mistaken. Anthropic publishes multilingual scores for a limited set of languages, and Claude is capable in many more than the ones benchmarked. It handles most world languages written in standard Unicode characters.

Expect some variation, though. Claude is particularly strong in widely spoken languages. In languages with fewer digital resources, it still keeps meaningful capabilities. Since you have no published figure to lean on for your language, test Claude on it directly with inputs that represent your use case. The same step is worthwhile for any language your application depends on, benchmarked or not.